Choosing a Claude Mythos model rules out one AWS route for adaptive thinking, the feature that lets Claude size its reasoning per request. That route covers Claude Haiku 5.5, Claude Sonnet 4.6, 5, 5.5, and 5.6, Claude Opus 4.6, 4.7, 4.8, 5, 5.5, and 5.6, and Claude Fable 5, 5.1, and 5.2, with identical lists for Managed Agents and the Messages API. No Mythos version appears on either list for this platform, which is Claude Platform on AWS.